**`stream=False` in the ticket router sample: deliberate or leftover?**

Deliberate. Anthropic's Python ticket classification example has Claude return a one-sentence summary in `<summary>` tags and a category label in `<intent>` tags, and it extracts both with regular expressions run over the finished text. Since the parsing happens once, on the complete response, the example doesn't stream. The deployment code states that choice explicitly in the Claude API call:

```python
message = client.messages.create(
    model="claude-haiku-5-5",
    max_tokens=2048,
    output_config={"effort": "low"},
    messages=[{"role": "user", "content": classification_prompt}],
    stream=False,
)
```

The evaluation version of the same function leaves the `stream` argument out, and it too parses the whole response in a single pass.